**Q: I set my validator to expect `typ: JWT` and my MCP server's URL as the audience. Every Claude Managed Agents grant fails. What are the right values?**

Both expectations are off. A workload authorization grant (beta, by request) carries the `typ` header `oauth-wag+jwt`, and you should require exactly that. Its `aud` claim is your server's issuer, meaning the URL that identifies your authorization server. The MCP server's URL arrives separately in the `resource` parameter. Accept `aud` as a string or as an array with that one item:

```json
{ "aud": ["https://auth.example.com"] }
```

Reject an array that holds additional audiences, even if your issuer is among them.